A hiring coordinator wants to read through the text of a recorded team briefing before using it to draft candidate questions. As one unbroken block it is hard to skim, and she has been adding line breaks manually.

The Claude Cookbook's Deepgram notebook (Python, published April 10, 2024) has a cell that prints a Deepgram transcript sentence by sentence, ahead of the step that sends it to Claude:

```python
import json

OUTPUT = "transcript.json"

def print_transcript(transcription_file):
    with open(transcription_file) as file:
        data = json.load(file)
        result = data["results"]["channels"][0]["alternatives"][0]["transcript"]
        result = result.split(".")
        for sentence in result:
            print(sentence + ".")

print_transcript(OUTPUT)
```

The function splits the transcript string on `"."` and prints each piece with a period added back. She sets `OUTPUT` to the file that she wants to read, here `transcript.json`, and makes sure that the file is already in the content directory before running the cell.